# Comparison: the events Deal Desk sends to a session

Deal Desk, Anthropic's workshop app for Claude Managed Agents, uses one SDK method, `client.beta.sessions.events.send()`, for several different jobs. The type of event determines the effect.

| Event | Where it appears in the workshop | Effect |
| --- | --- | --- |
| `user.message` (first) | TODO 3, `app/api/steer/[id]/route.ts` | Flips the session from idle to running |
| `user.define_outcome` | TODO 3, same route | Declares what done looks like |
| `user.tool_confirmation` | TODO 6, `app/api/confirm/[id]/route.ts` | Resolves a run paused on a gated tool call |
| `user.message` (follow-up, mid-run) | Stretch idea | The agent incorporates the new instruction |
| `session.pause`, `session.resume` | Stretch idea | Pause and resume |

Messages and outcomes both come from the chat input. They differ in purpose: a message speaks to the agent, while an outcome sets the target for a grader. According to the starter README, the grader emits `agent.outcome_evaluated` events, and the Deal Desk UI renders them as the graded investment thesis.

Two kinds of pause appear in the table. One originates in a tool's configuration, because a tool with an `always_ask` permission policy stops the run and surfaces Allow / Deny buttons until a `user.tool_confirmation` event settles the question. The other is requested by the application, since the README says that `sessions.events.send()` accepts `session.pause` and `session.resume` events.

Only the first three rows belong to the seven TODOs. Mid-run steering and pause/resume are extensions that the README suggests as stretch ideas.